A middle school science teacher in Texas wants three versions of a lesson, and she needs them tied to the standards her state actually uses.

The `k12-lesson-differentiation` skill in anthropics/k12-teacher-skills names her state specifically. For any science lesson, Claude is told to resolve the standard in the Learning Commons Knowledge Graph with `find_standard_statement`, passing `academicSubject="Science"` and, when the state is known, `jurisdiction="<state>"`. Texas uses TEKS Science, so for a Texas teacher the parameters are:

```
academicSubject="Science"
jurisdiction="Texas"
```

The lookup yields the verbatim text of the Performance Expectation (PE), which is the science standard being taught, along with its `caseIdentifierUUID`, the identifier stored for later calls. Whenever a jurisdiction is passed and the graph returns a state-specific standard, the skill says to use that standard's code and text verbatim.